A woman who runs a small pottery studio needs a blog post, a newsletter and a press release for the same opening, and she doesn't know how each one should be laid out. Anthropic publishes a skill for this kind of work, `content-creation`, in the marketing plugin of its GitHub repository anthropics/knowledge-work-plugins, at `marketing/skills/content-creation/SKILL.md`. The file holds guidelines and frameworks for six kinds of marketing content: blog posts, social media, email newsletters, landing pages, press releases and case studies. Her three pieces each have a template there. The plugin is designed primarily for Cowork, Anthropic's agentic desktop application, and also works in Claude Code. It installs with two commands:

```bash
claude plugin marketplace add anthropics/knowledge-work-plugins
claude plugin install marketing@knowledge-work-plugins
```